**Do Claude Agent SDK subagents have to live in code? And what if I have a `code-reviewer` both in a file and in my `query()` options?**

They can live in files. As an alternative to programmatic definition, you can define subagents as markdown files in `.claude/agents/` directories. The programmatic route, passing definitions through the `agents` parameter of your `query()` options, is the recommended one for SDK applications. When the names collide, the code wins: programmatically defined agents take precedence over filesystem-based agents with the same name. In your case the `code-reviewer` from the `agents` parameter is the one used, which is worth checking if edits to the markdown file appear to have no effect.